**Claude Platform on AWS, set beside Amazon Bedrock**

Claude Platform on AWS is operated by Anthropic, and its charges are billed through AWS Marketplace. Amazon Bedrock is the other way to use Claude on AWS: AWS operates it, inside the AWS security boundary. Both are cloud offerings that let a team keep the account and billing it already has, so the operator is a central difference between them.